**Q: We're a small finance team and I'm curious whether the Claude Cookbook's ratio example does more than arithmetic. What does it cover?**

It goes beyond arithmetic. The Financial Ratio Calculator is an example custom skill in the Claude Cookbook tutorial "Building custom Skills for Claude" (October 15, 2025). A custom skill is a package of expertise that you create to teach Claude your own workflows and domain knowledge. This one analyzes a company's financial health in four ways:

- It calculates key ratios, including ROE, P/E and Current Ratio.
- It interprets those ratios with industry context.
- It generates formatted reports.
- It works with data supplied as CSV, JSON or text.

The tutorial uploads it with the display name "Financial Ratio Analyzer", so that is the name you will see when listing your custom skills.